A freelance developer named Tomasz has been hired by a lending startup. The founders want an automated assistant that can report on how well their Plaid Link flow converts, how much of Plaid they are using, and what is wrong when a particular Plaid Item misbehaves. Tomasz already works with the Anthropic API and would like to build on it.

Plaid Developer Tools, a plugin in the Claude marketplace on claude.com, addresses this case. According to its listing, it "Enables developers to build agents that fetch Plaid Link conversion insights, usage metrics, and Item diagnostics using the Anthropic API." The three kinds of data line up with the founders' three requests: conversion insights for Link, metrics for usage, and diagnostics for Items. Tomasz can start from the listing's "Add to Claude" button.